**Why some corporate-legal drafts say "research notes, review with counsel"**

A memo, consent, minutes draft or diligence memo headed "research notes, review with counsel" was produced for someone who identified as a non-lawyer, while the same kinds of documents made for a lawyer get the privilege header. The choice between the two headers comes from one setup answer: who will be using the plugin day to day. Claude asks it in the cold-start interview of the corporate-legal plugin, which Anthropic publishes in the GitHub repository anthropics/claude-for-legal.